An engineer on a plant-identification app wants to test whether Anthropic can reach her AWS KMS key, but her manager hasn't yet decided which workspace will use it. She worries that pasting in the ARN will commit the team.

On Claude Platform it won't. Customer-managed encryption keys (CMEK) are set up in three distinct actions on the Claude Console's Data retention page. First, **Add key** registers the key in the **Encryption keys** list. Second, **Verify** checks it and shows **Connected** on success. Third, you select a workspace, pick the key under **Encryption key**, click **Save**, and confirm.

She can complete the first two now; they don't yet protect any workspace. The third is the irreversible one: an attached key can't be removed or replaced, and if it's deleted, Anthropic can't recover the data it protects.